Teachers using a Ruby gradebook send messages like "add 2.5 points for Dana, late bus" or simply "minus 1 for Leo". The number is always there, and the explanation only sometimes.

Structured outputs on Claude Platform lets a schema define Claude's reply, and the Ruby SDK builds that schema from an `Anthropic::BaseModel` subclass. Every field takes one declaration with a fixed order: `required` or `optional`, then the name as a symbol, then the type. Any extra keywords come after the type, on that same declaration.

```ruby
class Adjustment < Anthropic::BaseModel
  required :value, Float
  optional :reason, String, doc: "why the grade changed"
end

class Output < Anthropic::BaseModel
  required :adjustments, Anthropic::ArrayOf[Adjustment], min_items: 1, max_items: 10
end
```

Here `required :value, Float` holds the points, and `optional :reason, String` holds the explanation when a teacher gives one. `doc:` adds a field description, while `min_items:` and `max_items:` set array-level constraints. The feature is stable and supported on models including Claude Sonnet 5.6.